`disableWindowsBashCommandSplit`, a managed (organization-deployed) Claude Code setting for Windows available from v2.1.319, has a side effect when it is `true`. Because Claude Code no longer splits long Bash commands on the Git Bash command line, commands of about 7,000 characters or more can be truncated, and so can shorter commands with many quotes. A truncated command usually fails with a syntax error in the Bash tool's output, such as:

```
unexpected EOF while looking for matching
```

When a long command fails this way, the developer should ask Claude to break it into shorter commands.